**Fable and Mythos: uneven platform coverage for geographic inference**

A Claude model's support for data residency depends on where the model is accessed. Data residency means the controls over where data is processed and stored, including the `inference_geo` parameter that selects where inference runs. Only select models offer it, and three platforms each have their own list. The Fable and Mythos families show how those lists diverge.

Fable coverage is uniform. Claude Fable 5.2, Fable 5.1 and Fable 5 work with data residency on the first-party Claude API, on Claude Platform on AWS and on Claude Models on Google Cloud (Anthropic managed). A workload on any of these three models finds the feature on all three platforms.

Mythos coverage has two tiers. The numbered releases, Claude Mythos 5.2, Mythos 5.1 and Mythos 5, are supported on the Claude API and on Claude Models on Google Cloud (Anthropic managed), and they are missing from the list for Claude Platform on AWS. Claude Mythos Preview is narrower: the Claude API is the one platform that lists it, and there it works with both the Messages API and Claude Managed Agents.

| Models | Claude API | Google Cloud (Anthropic managed) | Claude Platform on AWS |
| --- | --- | --- | --- |
| Fable 5.2, 5.1, 5 | Listed | Listed | Listed |
| Mythos 5.2, 5.1, 5 | Listed | Listed | Not listed |
| Mythos Preview | Listed | Not listed | Not listed |

These rows account for every difference among the three lists. The Claude API has the longest one. Removing Claude Mythos Preview from it gives the list for Claude Models on Google Cloud (Anthropic managed), and removing the remaining Mythos models gives the list for Claude Platform on AWS.